`session.pause` and `session.resume` are events that `sessions.events.send()` accepts, according to the README of Anthropic's Deal Desk starter app for Claude Managed Agents. The README lists pause and resume among its stretch ideas, beyond the seven core TODOs. It also suggests mid-run steering: sending a follow-up `user.message` while the agent is running and watching the agent incorporate the new instruction.